A handoff memo in the legal-clinic plugin, part of Anthropic's claude-for-legal GitHub repository, is the end-of-semester document prepared for each active case. It contains a case summary covering facts, practice area and current posture; the outgoing student's name and, if relevant, the relationship built with the client; pending deadlines; open issues or decisions pending; and the communications history. It also points to the case files for documents drafted or filed to date, states what the incoming student needs to know or do first, and carries the professor's flags for that student, if there are any.